**Questions from a cloud admin about Enterprise Frontier Safeguards**

Enterprise Frontier Safeguards (EFS) is a beta feature. These answers apply to Claude Models on Google Cloud (Anthropic managed).

*What is my part in the setup?*
As cloud admin, you run a setup file supplied by the Claude Console. The file creates a Google Cloud Storage bucket and a key, and it grants Anthropic access. An Organization Admin then works in the Claude Console to connect the bucket, turn on EFS for each workspace and attach any key. Your company's reviewers handle Safety Cases once setup is finished.

*Where does my work fall in the sequence?*
It comes first. The three parts are adding cloud resources (the storage bucket and encryption key), turning on EFS for a workspace, and checking the setup. The Claude Console used for this is opened from the Google Cloud console. Planning precedes all three parts, because some choices are permanent.

*Which bill grows?*
Your cloud provider's bill does. Anthropic charges nothing for EFS, while the provider bills for storage, reads, writes, key operations and any applicable network transfer.

*Does the bucket's location matter?*
Pick the cloud account and region before starting. Anthropic reads from and writes to the bucket from its own regions, and that can change what you pay for network transfer.

*What data may be kept?*
After the organization gets EFS access, any workspace configured to retain data may keep copies of API requests and responses, whether it retains them in your bucket or in Anthropic-managed storage. Your team can read a copy in two cases only: **Safety Case and Transcript storage** is connected, or Anthropic flags the copy for your review. Changing workspace or organization settings later leaves existing copies in place.